**Questions and answers for teams using the Zoom Meeting SDK Unreal wrapper**

The answers here come from the "Unreal Versioning and Compatibility" reference in the Zoom plugin, a partner-built Claude plugin published in the anthropics/knowledge-work-plugins repository on GitHub. The wrapper is the Unreal Engine layer over the Zoom Meeting SDK.

*A method exists in C++. Can a team assume it is usable from Blueprint?*
The Zoom plugin's reference advises confirming it. Wrapper API availability should be checked in both the C++ path and the Blueprint path. A team that finds a method on one path, for example, still looks for it on the other before planning a feature around it.

*Why does the Unreal package's changelog lead to Windows?*
At the time of the reference, the Unreal package's `CHANGELOG.md` pointed to a Windows changelog URL. The reference gives no cause beyond calling it a packaging inconsistency.

*Was the Unreal wrapper level with the other platforms?*
It was not, in the workspace snapshot the reference covers. There, the Unreal wrapper package, at `v6.1.5.43366`, was behind the current package streams for mobile and desktop.

*What has to happen before integration begins?*
Compatibility with the project's Unreal Engine version should be validated ahead of integrating the Meeting SDK.

*How should a team keep track of its findings?*
The reference recommends a version matrix whose three axes are Unreal Engine version, wrapper version and Meeting SDK behavior.